The Pre-Recorded Audio Notebook is the notebook offered in the Deepgram section of the Claude Cookbooks, the anthropics/claude-cookbooks repository on GitHub. It lets developers transcribe pre-recorded audio using Deepgram, a company whose capabilities include speech-to-text. The notebook is listed in the README of the third_party/Deepgram folder, which is titled "Deepgram <> Claude Cookbooks".